Whether a `POST` creates or modifies a Claude Managed Agents (beta) environment depends on the URL. Sent to `/v1/environments`, it is CreateEnvironment; sent to `/v1/environments/{environment_id}`, it is UpdateEnvironment. `GET` splits the same way. Without an ID it lists environments as ListEnvironments, and with an ID it fetches the details of one as GetEnvironment. A `DELETE` request goes to the path with the ID and runs DeleteEnvironment.